Tomás builds a birdwatching journal for iPhone on his own, in the evenings. He wants Claude in the app, but he has no wish to run a server just to hide a secret key, and he knows a key shipped inside the app can be pulled out.

App Attest authentication in Claude for Foundation Models fits his case, and it is the package's recommended mode. The Swift package is in beta, targets the OS 27 betas, and its APIs may change before general availability. Tomás registers the app in the Anthropic console to get a client ID and passes it in:

```swift
ClaudeLanguageModel(name: .sonnet5, auth: .appAttest(clientID: "clid_..."))
```

Each install then proves through App Attest that it is a genuine, unmodified copy, and usage bills to his workspace. The app ships no key and needs no developer backend. The mode works in development and production but requires a physical device.